To let Claude for Government members carry their Claude Desktop data to a new computer in an unencrypted zip file, an administrator works in a web browser, because the switch is in the admin portal and not in the desktop app. The path runs from **Settings** to **Config** to **Product availability**. There the administrator opens the relevant setting, switches it on, and confirms with **Save changes**. The setting is named **Export and import between computers**, and it is off until someone enables it.